**Customer-held storage in Enterprise Frontier Safeguards**

A platform that serves its own customers through Claude can arrange Enterprise Frontier Safeguards (EFS) so that a customer holds the storage bucket. That bucket lives in Amazon S3 or Google Cloud Storage. The customer may also bring a key, but the key is optional, so a customer-held bucket with no customer-held key is a valid arrangement.

Two needs justify this setup. One is a customer who has to keep safety data inside their own cloud account. The other is a customer who has to be able to revoke their key.

Routing is handled by a workspace. The platform links a workspace to that one customer and to nobody else, with the customer's bucket and any key attached, and sends the customer's traffic through it. The customer's team then reviews the Safety Cases that belong to them.

Control over a key follows possession: in EFS, the party holding a key can revoke it for the traffic that uses it. A customer who holds their own key therefore has the power to revoke it for their traffic.

The arrangement also changes how far a failure reaches. When the platform's key or bucket fails, every customer whose traffic depends on that key or bucket is affected. When a customer's own key or bucket fails, the effect is usually confined to that customer.